Prompt caching, the Claude feature that caches prompt prefixes, can be used together with the Message Batches API. When requests in a batch begin with the same prefix, caching that shared portion reduces cost and latency. Cache hits in a batch are best-effort, because asynchronous requests can be processed concurrently and in any order.